Tomás subscribed his pull request to ongoing reviews from Code Review, Claude's pull request reviewer, with `@claude review always`. The branch has since turned into a long experiment, and he wants to end the subscription without setting off one more review on the way out.

Code Review gained a command for exactly this in Claude Code 2.1.307, released October 21, 2026. On the pull request, Tomás writes:

```
@claude review stop
```

That ends the `@claude review always` subscription on that pull request, and no new review starts. Two other spellings, with `off` and `pause` in place of `stop`, do the same thing:

```
@claude review off
@claude review pause
```